A freelance accountant wants an exported wallet list that is readable as soon as it opens, with clear headings, columns wide enough for the data and dollar amounts stored as numbers.

The `tres-export-3rd-party-contacts` skill in the TRES Finance plugin for Claude Code sets formatting guidelines for the XLSX workbook it builds:

- The header row is bold on all tabs.
- Column widths are auto-fitted for readability.
- USD columns are formatted as numbers through Excel number formatting, with no $ prefix in the cells.
- The "Contacts" tab is the first and active sheet when the file opens.

The last rule has a stated reason: "Contacts" is the tab the user works in, filling in names and tags. The USD columns belong to the other tab, "Address details", and are Inflow USD, Outflow USD and Total USD.